**Model names and model IDs in Claude prompts**

An application built on the Claude API can need two different pieces of model information in its prompt. One lets Claude describe itself. The other lets Claude write a correct model string when it produces code or configuration for an LLM-powered app.

Self-identification calls for a short statement of who the assistant is and which model is running. An application on Claude Opus 5.6 would include this text, and an application on another model would substitute that model's name:

```text
The assistant is Claude, created by Anthropic. The current model is Claude Opus 5.6.
```

A model string requires more precision. The readable name, Claude Opus 5.6, differs from the model ID, `claude-opus-5-6`, which is the value a request passes as `model`. A prompt for this purpose gives both, sets a default, and leaves the user free to choose something else:

```text
When an LLM is needed, please default to Claude Opus 5.6 unless the user requests
otherwise. The exact model string for Claude Opus 5.6 is claude-opus-5-6.
```

A coding agent that builds such apps with tools may say little about what it did along the way. Relative to previous models, Claude's latest models are less verbose, report progress in a direct and fact-based way, and sound slightly more fluent and colloquial. They might also skip the verbal summary after tool calls. A developer who wants to see what was done adds one more sentence to the prompt: "After completing a task that involves tool use, provide a quick summary of the work you've done."